**Q: Why do some terms in a Datadog log query start with `@` and others don't?**

The prefix tells Datadog which kind of field you mean. In the log query syntax described by the `datadog-api` skill's endpoint reference, in Anthropic's claude-tag-plugins repository, an `@` prefix marks a log attribute, and no prefix marks a reserved field. The reserved fields it names are service, status, host and source. Its example mixes both kinds:

```
service:web status:error @http.status_code:>=500 "exact phrase" -excluded
```

In that query, `service` and `status` are reserved, so they appear bare, while `http.status_code` is a log attribute and is written `@http.status_code`. The example also includes a quoted exact phrase and a term prefixed with a minus sign.